Farah is porting timestamp handling from a Python configuration parser, and her first instinct is to reach for JavaScript's built-in date object. The run1-toml Translation Rulebook in anthropics/code-migration-kit-with-claude-code, which covers the port of toml 0.10.2 to TypeScript, rules that out.

It forbids JS `Date` as the data model and gives two reasons: mutability and millisecond precision loss. In its place, Python's `datetime`, `date` and `time`, together with toml's `TomlTz`, map to three classes named `TomlDateTime`, `TomlDate` and `TomlTime`. All three live in `tz.ts`. They store the components of the value plus the raw offset string, and output goes through `toISOString()`. Following the rulebook, Farah would write those three classes in `tz.ts` and keep JS `Date` out of the parsed data.